**Q: I wrote one helper for both replies to a custom tool call. Can they share an ID key?**

Claude Managed Agents, TypeScript SDK. My helper puts `tool_use_id: event.id` on the confirmation and on the result, since both point at the same call.

**A:** They share the value, but each event type has its own key. The approval event, `user.tool_confirmation`, uses `tool_use_id`, even when the tool is a custom one. The output event, `user.custom_tool_result`, uses `custom_tool_use_id`. Set both to the `id` of the `agent.custom_tool_use` event. These two sends answer an approved call:

```typescript
await client.beta.sessions.events.send(session.id, {
  events: [{ type: "user.tool_confirmation", tool_use_id: event.id, result: "allow" }],
});
await client.beta.sessions.events.send(session.id, {
  events: [
    {
      type: "user.custom_tool_result",
      custom_tool_use_id: event.id,
      content: [{ type: "text", text: "All 42 tests passed." }],
    },
  ],
});
```